**Four mistaken beliefs about Claude Managed Agents, corrected (Python SDK)**

**"A session is all I need to create."** A run depends on three calls. `client.beta.environments.create` makes the environment, `client.beta.agents.create` makes the agent, and `client.beta.sessions.create` connects them through `environment_id` and `agent`. The agent has to be there before the session call is made.

**"Each incoming request should get a fresh agent."** Agents persist. Create one, save the ID that `agents.create` returns, and hand that ID to every later `sessions.create`. In production the create call is part of setup and stays out of request handlers.

**"The `agent` argument must be a dictionary."** A string works too. Both lines below are valid values, and both refer to an agent created beforehand:

```python
short_form = agent.id
versioned_form = {"type": "agent", "id": agent.id, "version": agent.version}

session = client.beta.sessions.create(
    agent=versioned_form,
    environment_id=environment.id,
)
```

The dictionary adds the agent's version to the reference; the string carries only the ID.

**"Since the SDK can create agents, Python is the best place to define them."** The recommended route is to write agent and environment definitions as version-controlled files and sync them using `ant apply`, a command of the `ant` CLI. The SDK's create methods serve applications that must provision these resources programmatically.